A developer advocate wants to show how a newly added public helper is used. His draft program hardcodes a key, calls an internal function to skip a step, and prints intermediate values left over from debugging.

The draft fails the definition in the CLAUDE.md contributor guide of Anthropic's anthropic-sdk-rust repository. There, an example is a runnable program against a real backend. It uses only the public API, reads credentials and configuration from the environment, and has no debug output or workarounds.

To meet that standard, he removes the hardcoded key and reads it from the environment, replaces the internal call with the public one, and deletes the debugging prints. His instinct to write the program was right, since the guide says a new public helper usually comes with an example.